To show how each primary and secondary endpoint serves its matching objective, and why that endpoint was picked, a protocol can lay the information side by side. The layout has three columns, headed OBJECTIVES, ENDPOINTS and JUSTIFICATION FOR ENDPOINTS. The clinical-trial-protocol skill's FDA clinical protocol template, found in the anthropics/healthcare repository, calls for this table in Section 3, Objectives and Endpoints.